A user who wants to know what in their own ad accounts is spending and what is converting, where the leak is, and which single change matters can do that work from chat, seeing a preview before any change takes effect. The AdWhispr Ads & Marketing Agent plugin's Claude marketplace listing assigns this job to its included item named ads-manager.